Two added lines and one command enable the egress gateway, the proxy between sandboxes and the internet, in the Compose stack of self-hosted Claude Managed Agents. Work beside `docker-compose.yml`. In `.env`, list the permitted hosts with commas between them, as in `CMA_EGRESS__ALLOWED_HOSTNAMES=api.github.com`. Then name the files to load, including any extra Compose file of yours, as in `COMPOSE_FILE=docker-compose.yml:docker-compose.egress.yml`. Finish with `docker compose up --build -d`.

A `COMPOSE_FILE` variable in the shell wins over `.env`, so unset it. Don't write an `egress` section into `compose.config.yaml`; the other `egress` settings come from `docker-compose.egress.yml`.